A tester at a school-uniform retailer doesn't write application code. She wants to replay one sales question from a terminal, with a fixed reasoning budget and with Claude reasoning between function calls, and she wants the request readable enough to paste into a bug ticket.

The `ant` CLI accepts a YAML body for this. Reasoning between tool calls is interleaved thinking, and in manual extended thinking (the legacy `budget_tokens` mode) it needs a beta header, which `ant beta:messages create` takes through `--beta`:

```bash
ant beta:messages create --beta interleaved-thinking-2025-05-14 <<'YAML'
model: claude-sonnet-4-6
max_tokens: 16000
thinking:
  type: enabled
  budget_tokens: 10000
tools:
  - name: database_query
    description: Query the product database.
    input_schema:
      type: object
      properties:
        query:
          type: string
      required:
        - query
messages:
  - role: user
    content: "How many blazers were sold last month?"
YAML
```

Each `tools` entry has a `name`, `description` and `input_schema`. The header works on Claude Sonnet 4.6 but is deprecated there.